A software company runs a code review bot and a sales email assistant in separate Claude workspaces. Different teams own them, and each team would like its safety data in a bucket of its own.

Under Enterprise Frontier Safeguards (EFS), the beta offering that writes safety data to storage the customer owns, this works on Claude Platform and on Claude Platform on AWS. Each workspace can use its own bucket, and the selection is made per workspace in the Claude Console. The bucket for Sealed Safety Data, the encrypted prompts, responses, and model reasoning, is chosen under **Sealed Safety Data storage** on the workspace's Data retention page.

Google Cloud Storage adds a step. Anthropic limits the number of buckets and workspaces there, so if the teams want Cloud Storage buckets, they should talk to their Anthropic account team before building the layout.